"It shows the agent as resting, but the rehearsal plan has only two of the six songs." A choir director's complaint leads the developer to the PHP listener, which hangs up whenever the agent pauses. In Claude Managed Agents, a `session.status_idle` event carries a stop reason, and `requires_action` means that the session is waiting on your code. A client that is tailing the stream keeps streaming in that case.

The answering happens elsewhere: each paused call is answered at its own event. In the PHP SDK (beta namespace), an `agent.tool_use` or `agent.mcp_tool_use` event with `$event->evaluatedPermission === 'ask'` gets an allow or deny confirmation carrying that event's ID, with deny as the answer when the run is unattended. The idle check only decides whether to leave:

```php
if ($event->type === 'session.status_idle' && $event->stopReason->type !== 'requires_action') {
    break;
}
```